Support tickets at a ski-rental chain land in a Java backend whose dependencies live in a `pom.xml`. The developer wants Claude to tag each ticket by topic and had started hand-writing HTTP calls and JSON classes. The Anthropic Java SDK already supplies a client and typed request and response classes for the Claude API, and Maven pulls it in with one dependency: group `com.anthropic`, artifact `anthropic-java`, version `3.24.0`.

```xml
<dependency>
    <groupId>com.anthropic</groupId>
    <artifactId>anthropic-java</artifactId>
    <version>3.24.0</version>
</dependency>
```

After that, the code can create a client with `AnthropicOkHttpClient.fromEnv()` and send requests through `client.messages().create(params)`. If the chain reaches Claude through a cloud platform, the matching platform artifact, such as `anthropic-java-bedrock`, goes beside `anthropic-java` at the same version.